**Mid-conversation `role: "system"`: the position requirement and its error**

A `role: "system"` message inside a Claude API conversation must come after a user message, or after an assistant message that ends in a server-tool result. Any other position returns a 400. That error is not a binding failure, meaning it does not come from preserved thinking, the check on models such as Claude Fable 5.2 and Opus 5.5+ that compares replayed `thinking` blocks with the conversation that produced them. The remedy is to place the new message in an accepted position, such as after the `tool_result` message.